Model support for the effort parameter, which controls how many tokens Claude spends responding, covers these IDs on Claude Platform, grouped by family:

- Fable: `claude-fable-5-2`, `claude-fable-5-1`, `claude-fable-5`
- Mythos: `claude-mythos-5-2`, `claude-mythos-5-1`, `claude-mythos-5`, `claude-mythos-preview`
- Opus: `claude-opus-5-6`, `claude-opus-5-5`, `claude-opus-5`, `claude-opus-4-8`, `claude-opus-4-7`, `claude-opus-4-6`, `claude-opus-4-5-20251101`
- Sonnet: `claude-sonnet-5-6`, `claude-sonnet-5-5`, `claude-sonnet-5`, `claude-sonnet-4-6`
- Haiku: `claude-haiku-5-5`

Being on this list means a model accepts effort, though the `xhigh` and `max` levels are limited to some of these models.